**Why an Admin API key cannot create a Claude API service account**

An Admin API key is the wrong credential for creating a service account, the named non-human identity that federation rules target in a Claude API organization. The call accepts only an OAuth access token scoped to `org:admin`. Running `ant auth login --scope org:admin` produces such a token, and a workload identity federation rule can supply one too. This requirement applies to the beta Create Service Account endpoint, `POST /v1/organizations/service_accounts`, where the token goes in the `Authorization: Bearer` header.